**Should I prompt the executor on how to phrase its question to the advisor?**

*I assumed the working model fills in a query argument, like it does for my custom tools.*

No query argument gets filled in. With Claude's advisor tool (beta), the executor (the model doing the task) decides when to call the advisor (the stronger model it consults), just as it decides when to call any other tool. What it emits is a `server_tool_use` block with `name: "advisor"` and an empty `input`. The labor is divided: the executor signals timing, and the server supplies the context by handing the executor's transcript to the advisor. An empty `input` on that block is therefore the normal shape of the call.